**When the bash tool fits**

The bash tool (`bash_20250124`) is a Claude API client tool: Claude names shell commands and the developer's application runs them. It suits four areas of work.

| Area | Examples |
| --- | --- |
| Development workflows | build commands, tests, development tools |
| System automation | running scripts, managing files, automating tasks |
| Data processing | processing files, analysis scripts, managing datasets |
| Environment setup | installing packages, configuring environments |